**Budget, interleaving and caching questions for a thinking feature**

A developer working with the Claude API might need to know what rules a thinking budget follows and whether a given model is supported. The same project can raise questions about interleaving, about how a turn is structured, and about how caching behaves. On Claude Platform, the feature that has its own answers across these five areas is extended thinking.